Managed Agents has beta status wherever it is offered, and it is offered in two places: the Claude API and Claude Platform on AWS. Using Claude Managed Agents requires one beta header, `managed-agents-2026-04-01`. A beta header is the mechanism that gives access to experimental features and new model capabilities before they become part of the standard API.